After two software companies merge, an engineer consolidating their translation services finds a wiki note saying the acquired company's Claude API organization "probably" keeps no data at Anthropic. The same service has also used features that store data, and the engineer wants to know how to get that data removed.

The note refers to legacy zero data retention (Legacy ZDR), one of Anthropic's data handling arrangements for the Claude API. There are two ways to confirm whether an organization has it: check the contract terms, or contact the Anthropic account representative.

The account representative also answers the second question. For data from features that are not ZDR eligible, deletion options are discussed with that representative, so a single message can cover both the arrangement's status and the cleanup.